Standard Java collections supply the pieces of a raw JSON schema for Claude's structured outputs, which make the response follow that schema. Property definitions such as `Map.of("type", "string")` sit in a `LinkedHashMap<String, Object>`, required names sit in a `List.of(...)`, and `additionalProperties` is simply `false`. The Claude Java SDK takes each piece under its keyword name:

```java
import com.anthropic.core.JsonValue;

JsonOutputFormat.Schema schema = JsonOutputFormat.Schema.builder()
    .putAdditionalProperty("type", JsonValue.from("object"))
    .putAdditionalProperty("properties", JsonValue.from(properties))
    .putAdditionalProperty("required", JsonValue.from(List.of("name", "demo_requested")))
    .putAdditionalProperty("additionalProperties", JsonValue.from(false))
    .build();
```

The repeated call is `putAdditionalProperty(name, JsonValue.from(value))` on `JsonOutputFormat.Schema.builder()`.